**Q: Once I connect the Anrok plugin from the Claude marketplace, what can Claude actually see?**

The Anrok plugin's listing names six kinds of Anrok data that Claude can read after you connect it: transactions, filings, nexus status, customers, exemption certificates and product mappings. Matching tools appear in the plugin's tool list. For example, get_transaction covers transactions, list_filings covers filings, get_nexus_status covers nexus status, list_customers covers customers, list_certificates covers certificates, and list_product_id_mappings covers product mappings.